A recruiting agency streams interview transcripts from Zoom into its notes system. Omar, the developer on call, sees the feed cut out mid-interview, and his logs show that his server had opened a second connection to the same stream moments earlier.

The two events are linked. The zoom-rtms skill, part of the partner-built Zoom plugin in the GitHub repository anthropics/knowledge-work-plugins, lists "Only 1 connection allowed" among its critical gotchas for Zoom Realtime Media Streams (RTMS), the service that sends live Zoom media to a backend over WebSockets. New connections kick out existing ones.

The skill's advice is to track active sessions, so Omar's backend should record which sessions are already connected and check that record before connecting again. The skill also names one cause of duplicates: a webhook handler that is slow to return HTTP 200, which makes Zoom retry.